Tagging `@claude` on a pull request review comment asks Claude to address that comment and push the fix. Either a reviewer or the PR's author can do it, and the PR thread keeps a record of both the request and the resulting change. This fix loop runs through the claude-code-action, the Claude integration that runs in your own CI. The managed Code Review service behaves differently: there, commenting `@claude review` requests a fresh review.